A contractor named Tomás is naming a new Google Cloud Storage bucket for a publishing client, and his first idea is `gs://google-inference-archive`. The bucket will be registered with Anthropic through Terraform, and he wonders whether that name will be accepted.

It won't, for two reasons. In the Anthropic Terraform provider's `anthropic_beta_external_storage` resource, which represents a bucket in the customer's own cloud account, `provider_config.gcp.bucket_name` takes the name without the `gs://` prefix. The name also can't start with `goog` or contain `google` anywhere. Beyond that, it must be 3 to 63 characters drawn from lower-case letters, digits and hyphens, and it has to begin and end with a letter or digit, so capitals, underscores and a trailing hyphen are out.

Tomás drops the prefix and the forbidden word:

```terraform
gcp = {
  bucket_name = "inference-archive"
}
```